**Why a Slack workspace setting can come back null**

A null setting in a Claude Tag Slack workspace read through the Claude API, in the default mode, means the workspace has not set that value and inherits it. The default view of the `settings` object shows just the values stored on the workspace. The beta endpoint Get Slack Workspace, `GET /v1/organizations/claude_tag/slack_workspaces/{id}`, gives this view whenever its optional boolean query parameter `include_inherited` is absent from the request or is `false`.